**My Claude Code plugin's skill calls a little CLI I wrote. I assume I have to tell every user to install it and fix their `PATH` first?**

You don't. Place the executable in the plugin's `bin/` folder, which is how a Claude Code plugin ships a command-line tool. While the plugin is enabled, Claude Code adds `bin/` to the `PATH` of the shell it runs commands in. Claude, or a skill's instructions, can then call the tool by name, and the user installs nothing. For example, save this executable as `bin/hello-plugin`:

```bash
#!/bin/bash
echo "hello from my-plugin"
```

`hello-plugin` is now a command Claude can run. The `PATH` entry applies while the plugin is enabled and to the shell that Claude Code uses for commands.